Copywriters at a furniture retailer want clearer field hints in the product data that Claude Opus 5 extracts from supplier sheets. The engineer has been holding their edits back for a monthly batch, afraid that each wording change slows the next request.

Those edits are safe to ship as they come. On Claude 5.5 and earlier models, structured outputs compile a JSON schema into a cached grammar, and a change limited to `description` fields leaves that cache valid. Rewriting this line, for example, keeps the cached grammar:

```json
"material": { "type": "string", "description": "Main material, such as oak or steel" }
```

Structural edits are different. Adding a property or changing a `type` alters the schema's structure and invalidates the grammar cache. So does changing the set of tools in a request that combines structured outputs with tool use.